An appliance-repair chatbot stores its conversations and replays them to Claude on each turn. When the bot "hands over" a service manual, the developer's history builder records the manual as part of the bot's own reply. After an upgrade to Claude API version `2026-10-21`, those conversations start returning 400 errors, while chats without a manual still work.

Messages API requests contain messages with roles such as `user` and `assistant`, and each message holds content blocks. The history builder was putting the manual in a `document` block directly inside an `assistant` message. Under the header `anthropic-version: 2026-10-21`, a request with that placement returns a 400 error.

To repair it, the developer changes the builder so that no `assistant` message directly contains a `document` block. Saved conversations need the same check before replay, because the rule covers any request sent under this version, including one assembled from old history.